**Claude Code's default permissions**

Claude Code's default permissions are, in Anthropic's words, "purposefully conservative": every file write and every bash command asks for approval. Anthropic calls this a safe default. Its cost is that a developer can't kick off a large task and walk away, since frequent human approvals are requested along the way. Anthropic gave this description on March 24, 2026, when it introduced auto mode as a way to run longer tasks with fewer interruptions.